A developer's agent grades beginner coding exercises by running students' scripts, and the developer wants those scripts cut off from the web. With self-hosted Claude Managed Agents on Kubernetes, each session's commands run in a sandbox pod, and the setting that blocks internet access is `egress.mode: closed` in `cma-values.yaml`. In that mode, a sandbox reaches your servers and the dispatcher and has no DNS server, so `pip install` and `curl` to a website fail.

Data can still leave a `closed` sandbox. A script that carries its own key or token for your server can store data on that server, for example. Before the agent grades real submissions, check that pings are blocked, keep sandboxes off cluster DNS, and then read the mode's other limits in the documentation that ships in your release's archive.